Biomni is a Stanford-developed platform that automates literature reviews, bioinformatics analysis and experimental protocol design. Anthropic's article "Building AI agents for startups," published November 3, 2025, said Biomni compressed scientific research analysis from three weeks to 35 minutes, which it described as 800x faster, while maintaining human-level performance on biomedical benchmarks. The article added that its cloning experiments were validated as equivalent to 5+ year expert work.